A freelance data analyst named Tomasz likes to speak his requests aloud while coding, but one morning the speaking option in his editor is unavailable. Later a session running in the cloud is refused after he has begun a chat. Weeks earlier he had set a variable in his shell profile and forgotten it.

The variable is `CLAUDE_CODE_DISABLE_NONESSENTIAL_TRAFFIC`. Claude Code 2.1.336 changed the VS Code extension so that voice dictation is unavailable while it is set. The same release changed cloud sessions: with the variable set, they can be refused once a chat has started. Refusal is possible, not certain.

For the cloud sessions, the Claude Code changelog gives the route: open them on claude.ai/code. For dictation, the restriction holds while the variable is set, so Tomasz cannot dictate in the extension as long as he keeps it.